**Holding off on an upgrade while old file types are in use**

A warehouse inventory tool has typed Python code that pages through uploaded packing lists by reading `has_more` and `last_id`. Its maintainer can't rewrite that code this quarter and wonders whether to accept an automated dependency bump.

The answer depends on the SDK's Files API beta namespace, `client.beta.files` in Python. In releases before that namespace changed, its types match the shapes returned under the `files-api-2025-04-14` beta header, where a list response is `{ data, has_more, first_id, last_id }`. For Python, that means releases before 1.2.0; for TypeScript, before 0.122.0.

Code that depends on those types should stay on such an earlier release until it migrates off them. The maintainer therefore keeps Python's SDK below 1.2.0 for now. Later, he moves to `client.files` and the `page`/`next_page` cursor.